**We have an old system with no documentation, and the people who wrote it have retired. How does PwC use Claude Code on projects like that?**

Systems like this are familiar to PwC's legacy and mainframe modernization practice, led by partner Ussama Baggili. He told Anthropic that such projects often arrive last minute from clients who run AS400, an ERP system for supply chain, or a healthcare TPA system. These systems lack documentation or contain code that nobody can read anymore because its authors retired. The condition is that the client gives PwC access to its code. With that access, Baggili said, PwC uses Claude Code to run the analysis and very quickly give a point of view in a deliverable-worthy package, and the client ends up with documentation.